**Small click targets in Claude computer use**

Click accuracy falls as the element to be clicked gets smaller. Anthropic's May 13, 2026 best-practices guide for computer and browser use, which applies to the Claude 4.6 family (Opus 4.6, Sonnet 4.6, Haiku 4.5) and Claude Opus 4.7, says buttons, input fields and standard menu items are reliable across all resolutions within the safe zone. The difficult cases are checkboxes, system tray icons, dropdown arrows, small toggle switches and tree view expand/collapse buttons.

The typical symptom is a near miss, where the click lands in roughly the right area but not on the target. Besides small size, Anthropic names two other likely causes: detail lost when a 4K+ capture is downscaled, and distortion from forcing a non-native aspect ratio. The first is easy to quantify, since a checkbox 16px wide at 3840x2160 measures roughly 5px at 1280x720.

Four remedies follow. The first is zoom, a capability of Claude 4.6 and 4.7 models that lets the model examine a screen region at higher resolution before it clicks. Anthropic recommends it for dense UIs, and it is switched on in the tool configuration:

```python
{
    "type": "computer_20251124",
    "name": "computer",
    "display_width_px": 1280,
    "display_height_px": 720,
    "enable_zoom": True
}
```

Second, a developer who controls the UI can enlarge targets through a lower system DPI, browser zoom or UI scaling, and even a modest increase has a disproportionate impact on reliability. Third, keyboard shortcuts or tab-based navigation can be more reliable than clicking for very small elements. Fourth, the capture itself can change. On very high-resolution displays, Anthropic suggests Opus 4.7 for its higher resolution limit. On 4.6 models it suggests a lower capture DPI, display scaling, or focusing the screenshot on the relevant region. Resizing should preserve the original aspect ratio.